`x-api-key` is the authentication header for raw HTTP requests to the Claude API. In a cURL workflow its value comes from an environment variable: the key is exported once as `ANTHROPIC_API_KEY`, and every call then references that variable in the header. The first line is the setup step, and the second is the option that each `curl` command includes.

```bash
export ANTHROPIC_API_KEY="your-api-key"
```

```
-H "x-api-key: $ANTHROPIC_API_KEY"
```